Dividing daily users by monthly users for his meditation app, an indie developer gets 0.15 and has no idea whether that is good or bad.

Anthropic's metrics-review skill, found in the product-management plugin of the knowledge-work-plugins repository, calls this DAU/MAU ratio "stickiness" and gives two markers. Values above 0.5 indicate a daily habit, and values below 0.2 suggest infrequent usage. His 0.15 falls in the infrequent range. The skill adds two further points for reading active-user numbers. First, the trend matters more than the absolute number, so he should ask whether active usage is growing, flat or declining. Second, users should be segmented by type, because power users and casual users behave very differently. His next steps are to chart active usage over recent periods and split it between heavy and casual meditators.